Nadia, a data analyst, asks Claude Code to turn a week of sales figures into an interactive chart that colleagues can open in a browser. She wants Plotly for the graphs and a nicer typeface, and she wonders whether the page can load either one.

A Claude Code artifact fits. It is a live, interactive web page that Claude Code publishes from a session to a private URL on claude.ai. Every artifact is served under a strict Content Security Policy (CSP), a set of rules limiting what the page can do. The policy lets the page load typefaces from Google Fonts. It allows scripts from six public CDN hosts only: cdnjs, Tailwind, jQuery, unpkg, Plotly, and selected paths on jsDelivr such as `/npm/`. Plotly is on that list, so Nadia can ask:

```text
Build a dashboard artifact of this week's sales using Plotly and a typeface from Google Fonts.
```